**A rule that should outlast a single reply**

An agent in Claude Managed Agents (beta) has been drafting release notes for several turns when your team decides that every further draft must use British spelling. The rule should carry system-level weight, start with the turn it arrives with, and stay in force for all later turns. On a model that supports mid-conversation system context, one event type gives you exactly that scope and privilege: `system.message`, which you send to the session like other events.